**Two dates and one sending option to review for an unreadable message**

For teams on Claude Models on Google Cloud (Anthropic managed) or Claude Platform on AWS, two dates are worth comparing with a flagged message's send time: when message reads became available on the platform, and when the workspace began using its safety data bucket. A message older than either one may be unreadable through the Safety Cases API, as may a message sent with a user profile. Each of these is a possible cause of a 404 error that doesn't clear.